Adoption posters for an animal shelter start with Claude searching for placeholder images on a virtual desktop. The developer drops each requested action into a job queue served by four workers. Some runs leave the search box empty, and others capture the screen before any text appears.

With the computer use toolset (`computer_toolset_20260801`), one Messages API response can hold several member `tool_use` blocks. This is a batch action:

```json
[
  { "type": "tool_use", "id": "toolu_01HqCF3nJ4Vzr8sTkPZ2wxYA", "name": "left_click",
    "toolset_name": "computer", "input": { "coordinate": [640, 60] } },
  { "type": "tool_use", "id": "toolu_01Ppr3sZ3TnE9m6VUu4RyH2K", "name": "type",
    "toolset_name": "computer", "input": { "text": "pictures of cats" } },
  { "type": "tool_use", "id": "toolu_01Xf5W1sD8Q9aBcJ7kLmN2pQ", "name": "screenshot",
    "toolset_name": "computer", "input": {} }
]
```

The response shape matches parallel tool use, but these blocks must run one after another in `content` order, not concurrently. Later actions usually depend on earlier ones: `type` enters text into whatever the click focused. If one block fails, the rest aren't run.